A meal-delivery company's menu translator has been handed between three teams, and each remembers a different release of its Python client for Claude. The current owner needs the real answer before planning an upgrade.

There are two numbers to read for the `anthropic` Python SDK. The installed version comes from the project's environment, when one is available:

```bash
python -c "import anthropic; print(anthropic.__version__)"
```

The declared requirement is the `anthropic` entry in a manifest or lockfile: `pyproject.toml`, `requirements*.txt`, `setup.py`/`setup.cfg`, `Pipfile`, `uv.lock` or `poetry.lock`. If the project turns out to be on 1.x already, the dependency bump from 0.x is unnecessary and the remaining work is cleaning up call sites. If nothing declares the package, as in a bare scripts directory or when `anthropic` arrives transitively, the owner upgrades the code and notes the install command without creating a new manifest.